**Q: Same-version swap to the offline Claude Desktop package on Windows. When is it actually fine to proceed, and why do conversations survive?**

Proceed when all three conditions hold: the Windows build is 22000 or later, you could inspect every user's profile, and no user has a `Claude-3p` folder under `Claude_pzs8sxrjxfjjc\LocalCache\Local` or `Claude_pzs8sxrjxfjjc\LocalCache\Roaming`. The `Claude_pzs8sxrjxfjjc` folder is in `C:\Users\<user>\AppData\Local\Packages`.

On such a device, Claude Desktop on third-party (3P) keeps its conversations and settings in `C:\Users\<user>\AppData\Local\Claude-3p`. That location is outside `Claude_pzs8sxrjxfjjc`, which is the folder Windows can delete between removal and provisioning.

`Claude_pzs8sxrjxfjjc` may still contain data from Claude Desktop used outside 3P. The backup that you take before removing the standard package covers its `LocalCache` folder, so don't skip that step.